Withholding of cached `env` variables is a hardening step in Claude Code's server-managed settings. Several categories of variables in the cached `env` block stay inactive until the server confirms the payload for the session. This keeps a cached proxy, certificate authority, endpoint or credential value from redirecting, intercepting or re-authenticating the very fetch that confirms the payload. It covers only the server-fetched cache, so endpoint-managed settings deployed through MDM or `managed-settings.json` are unaffected.